The Introhive MCP Server, according to Introhive's Claude marketplace listing, lets Claude carry out several relationship tasks for a professional services firm. The listing names four of them: identifying who knows a key prospect, pinpointing at-risk accounts, surfacing cross-sell signals and generating meeting briefs. It adds "and more," so the list is not presented as complete, and it places this work inside a team's everyday workflow.